**I installed the Zoom plugin from Anthropic's knowledge-work-plugins repo and assumed I could call the zoom-cobrowse-sdk skill myself, like any other command. Is that how it works?**

Not according to its frontmatter, which marks the skill as not user-invocable. It is a background reference for the Zoom Cobrowse SDK, and it lists six trigger phrases instead. The relevant lines are these:

```yaml
name: zoom-cobrowse-sdk
user-invocable: false
triggers:
  - "cobrowse"
  - "co-browse"
  - "collaborative browsing"
  - "agent assist"
  - "customer support screen share"
  - "zoom cobrowse"
```

The phrases cover both spellings of co-browsing, the product name, and two support-oriented descriptions, "agent assist" and "customer support screen share".